With only 5–10 held-out incidents, a single grade moves the score by about 14 points, so the pass rate from replaying past incidents in Anthropic's oncall-kit is offered as a smoke test rather than statistics. Passing still requires ≥70% correct or partially correct diagnoses and no harmful ones. What matters at this checkpoint, according to the kit, is reviewing each wrong or harmful diagnosis individually; quantitative evidence comes later, in the shadow period, when diagnoses post for review and are graded. This is the Phase 3 (Validate) gate of the `oncall-setup` skill.